HIPAA eligibility does not extend to Claude Managed Agents, the beta feature available on the Claude API and on Claude Platform on AWS. Its status is "not eligible", and that status holds for all Managed Agents sub-features. The endpoints to which it applies are `/v1/agents`, `/v1/sessions` and `/v1/environments`. Zero data retention (ZDR) is a separate item with an exception of its own, for self-hosted Managed Agents under Legacy ZDR.